`WebFetch`, which fetches web pages in Claude Code, was improved in version 2.1.105 to strip the contents of `<style>` and `<script>` elements from the pages it retrieves. As a result, CSS-heavy pages no longer exhaust the content budget before the actual text of the page is reached.